Henrik is an architect at a company whose platform sits in the middle: it calls an outside server on one side, and customers' agents call it on the other. He needs a design that passes along only what has been approved and keeps clear whose keys are whose.

For this arrangement, the MCP Connections - Automations.app plugin, made by Automations.app and listed in the Claude marketplace, has the mcp-gateway-mapping skill. It plans how an authorized platform can act as MCP host/client to an external server. It also plans how that platform presents capabilities to downstream agents, the agents that sit behind it.

Two conditions shape the plan. The capabilities shown downstream are explicitly approved ones. And the plan avoids conflating credentials or server roles, so Henrik's design keeps each credential and each server's role distinct.